# How to measure a prompt cache miss in the Claude Messages API

Two parts of a `POST /v1/messages` response describe caching. The `usage` object shows what happened to the input tokens, and `diagnostics` explains why reuse fell short.

1. **Compute total input.** Add `input_tokens`, `cache_creation_input_tokens` and `cache_read_input_tokens`. The second counts tokens used to create the cache entry and the third counts tokens read from cache. Both can be null.
2. **Split the writes by TTL.** `usage.cache_creation`, an object or null, holds `ephemeral_5m_input_tokens` for the 5 minute entry and `ephemeral_1h_input_tokens` for the 1 hour entry. Both default to 0.
3. **Read the cause.** When the request supplied `diagnostics`, the response's `diagnostics.cache_miss_reason` says why the prefix of the request identified by `diagnostics.previous_message_id` was not fully reused. Its `type` is `model_changed`, `system_changed`, `tools_changed`, `messages_changed`, `previous_message_not_found` or `unavailable`.
4. **Read the size.** The first four types include `cache_missed_input_tokens`, the approximate number of input tokens that a matching prefix would have read from cache. The last two types lack that field.

In Python, on the parsed JSON response:

```python
def cache_report(message):
    usage = message["usage"]
    total = (usage["input_tokens"]
             + (usage.get("cache_creation_input_tokens") or 0)
             + (usage.get("cache_read_input_tokens") or 0))
    diagnostics = message.get("diagnostics") or {}
    reason = diagnostics.get("cache_miss_reason") or {}
    return total, reason.get("type"), reason.get("cache_missed_input_tokens")
```

The final `.get` returns `None` for `previous_message_not_found` and `unavailable`. A `None` type can mean that `diagnostics` was not supplied, that no divergence was detected, or that the diagnosis is still pending.